**Which firewall rules can go after the migration**

The cutoff date has passed, nobody at the shipping firm works in claude.ai anymore, and Noor has a ticket to remove the temporary network rules added for history import into Claude Desktop on 3P, the desktop app on the firm's own provider. The rules cover claude.ai, hcaptcha.com, *.hcaptcha.com, api.anthropic.com, and storage.googleapis.com.

Deleting all five could break things, and the answer depends on how the firm delivers settings. For an organization that uses the Enterprise Admin Console, claude.ai, hcaptcha.com, *.hcaptcha.com, and api.anthropic.com stay required for the console, while storage.googleapis.com does not. With MDM or a bootstrap server, auto-updates and other features can also use claude.ai and api.anthropic.com, so Noor should check the Telemetry and egress documentation before closing those two.